Looking for an Anthropic model that turns text into embeddings will come up empty, because Anthropic does not offer one. Embeddings, the numerical representations of text used to measure semantic similarity, have to come from another vendor when you build with Claude. The recommended approach is to compare several embeddings vendors against your particular use case. One candidate with a broad range of models, and the one that Anthropic's guide covers in detail, is Voyage AI by MongoDB.